For twenty minutes, the developer of a museum audio-guide writer has watched a session sit still. His agent ran fine on his Mac Studio yesterday. Today he gave it saved notes about each gallery, and now it neither starts working nor reports a problem.

He is using memory stores with Claude Managed Agents (beta on the Claude API) in a self-hosted environment, where his own worker process downloads each store into a directory under `/mnt/memory`. One cause of this silence on macOS is that `/mnt/memory` was never set up. The worker can't create the store's directory, so it fails the work item it claimed, and the session stays idle with no error event.

A quick check:

```bash
ls -ld /mnt /mnt/memory
```

On a prepared Mac, the first line ends with `/mnt -> System/Volumes/Data/mnt` and the second shows the worker's user as owner. Otherwise, he creates `/System/Volumes/Data/mnt/memory` and links `/mnt` through `/etc/synthetic.conf`.